**Q: Which tools in the GrowSurf plugin for Claude handle building a campaign and setting up its rewards and webhooks?**

Six tools in the GrowSurf plugin, listed in the Claude marketplace for managing referral and affiliate programs, deal with creating and configuring campaigns. For the campaign itself there are `growsurf_create_campaign` and `growsurf_clone_campaign`. Rewards have a create and delete pair, `growsurf_create_campaign_reward` and `growsurf_delete_campaign_reward`. Webhooks follow the same pattern with `growsurf_create_campaign_webhook` and `growsurf_delete_campaign_webhook`. The listing's description speaks of programs, while these tool names use the word "campaign". Anthropic cautions on that page that it does not control which tools developers make available and cannot verify that they won't change.